**Availability date of Claude 3.5 Sonnet and Artifacts**

Claude 3.5 Sonnet and the Artifacts feature both became available on June 20, 2024. The shared date is stated in an evaluation answer in the Claude Cookbook guide "Retrieval augmented generation" (July 2, 2024), where the answer generated by the guide's pipeline and the reference answer gave the same day for the model and for the feature.